**A Worked Example: One Java File with the Java LSP (Eclipse JDT.LS) Plugin**

Suppose a developer has installed the Java LSP (Eclipse JDT.LS) plugin for Claude Code and turns to a `.java` file that contains a syntax mistake and an untidy list of imports. The plugin's marketplace listing indicates which capabilities apply at each stage.

*Starting work.* The Java language server, a program that analyzes Java code on another tool's behalf, activates automatically because the file is a `.java` file. Claude Code will then use it for code suggestions, error diagnostics, and refactoring operations as work on the project continues.

*Finding the mistake.* Syntax error detection is part of the plugin's real-time code intelligence, and it is the feature relevant to the broken line. Semantic highlighting belongs to the same real-time set.

*Writing new code.* Code completion is also provided in real time, and it is accompanied by Javadoc hovers. Javadoc is Java's format for documentation comments.

*Cleaning up.* Refactoring means restructuring code without changing what it does. The listing names four refactoring capabilities: import organization, code actions, quick fixes, and source refactoring. Import organization is the one that matches the untidy imports in this file, while the other three remain available for further changes to the code.